`/comp-analysis`, the compensation skill in Anthropic's HR plugin, names five key variables in its framework. Role means function and specialization. Level covers IC (individual contributor) levels and management levels. Location refers to geographic pay adjustments. Company stage distinguishes startup, growth and public companies. Industry is illustrated by the contrast of tech, finance and healthcare.